Before recommending a website plugin to a client, agency strategist Leonie wants to see whether its tools in Claude mention sites, publishing, visitors and forms. She checks the Claude marketplace listing for Ploy, an AI marketing platform, and finds these eleven names among its tools:

```
ploy_sites
ploy_site_status
ploy_site_publish
ploy_site_publish_status
ploy_visitors
ploy_form_submissions
ploy_artifact
ploy_artifacts
ploy_document
ploy_documents
ploydb_column
```

Four names refer to sites, two of them to publishing. Visitors and form submissions each appear once, in line with the listing's statement that users can review identified visitors and form submissions to find new leads. Artifact and document each come in singular and plural forms. The last name, `ploydb_column`, is the only one that starts with `ploydb_` instead of `ploy_`. The full list also includes others, such as `ploy_start` and `ploy_stop`.